**Q: Looking at a Claude Tag channel's JSON, does the pool ID come back masked or marked when the pool is limited to certain members?**

The ID comes back like any other. A Claude Tag API read of a channel or workspace on a restricted pool (a self-hosted runner pool that only some members may use) returns the pool's `ccpool_` ID just as it would for an unrestricted pool.

Echoing the value is harmless as long as it goes back to the level that stores it: the environment stays unchanged. Changing or clearing `environment_id` on that level is a different matter and returns `400` with `runner_pool_restricted`. So does using the ID to put some other level on the restricted pool. The Claude Tag API is in beta and limited to Claude Enterprise organizations.